**A sixty-company request that goes nowhere**

A portfolio associate pasted sixty tickers into one message and asked Claude to analyze them all. What came back was too sprawling to use, and a second attempt didn't finish. This is a known scope problem in financial analysis with Claude: requesting analysis of 50 or more companies at once can produce overwhelming results or cause the analysis to fail entirely.

The fix is to split the universe into smaller groups of 5-10 companies, have Claude analyze each group, and then combine the results. For sixty names, that could mean six batches of ten. If the associate wants detailed analysis of each company, the general guideline is tighter still, at 3-5 companies per request.